Oren maintains a lookup table that maps model names to how many tokens each can hold, so that his Claude Code helper script can size its output. Each unfamiliar model name sends him back to edit the table.

Since the helper runs as a hook, a command that Claude Code starts at lifecycle events with JSON on stdin, it can read the number directly. The `context_window` field is an object whose `context_window_size` is the model's context window in tokens, such as `200000` or `1000000`.

```python
import json, sys

data = json.load(sys.stdin)
size = data.get("context_window", {}).get("context_window_size")
```

Two limits apply. The auto-compact window can be smaller than this figure, so the number isn't necessarily where automatic compaction is set. The field also needs Claude Code v2.1.345 or later, where it is present for events such as `PreToolUse`, `PostToolUse`, `PermissionRequest`, `Stop` and `SubagentStop`.